**Filtering Claude Code prompt events for `command_source = plugin` returns nothing, even though we use plugin commands daily. Is the value spelled differently?**

There is no `plugin` value. On Claude Code's `claude_code.user_prompt` OpenTelemetry event, `command_source` records where an invoked command came from, and it takes one of three values: `builtin`, `custom`, or `mcp`. Commands supplied by a plugin are reported as `custom`, so this attribute alone won't separate them from other custom commands.

Filter on `custom` to include them. If you also need to see which command was run, look at `command_name`, which shows real custom, plugin, and MCP command names only when `OTEL_LOG_TOOL_DETAILS=1` is set.